**I already have `agent`, `environment` and `vault` objects in my Python script. How do I tie them together so the agent's GitHub MCP server gets its credentials?**

Hand all three IDs to the session-creation call. With the Python SDK for Claude Managed Agents (beta, so the call lives under `client.beta`), it looks like this:

```python
session = client.beta.sessions.create(
    agent=agent.id,
    environment_id=environment.id,
    vault_ids=[vault.id],
)
```

Note that `vault_ids` takes a list, even for one vault. A vault is a preregistered collection of credentials referenced by ID. For the GitHub Model Context Protocol (MCP) server to be authenticated, the vault needs a credential whose `mcp_server_url` points to the same server as the `url` in the agent's `mcp_servers` entry. Without such a credential, the connection is attempted unauthenticated.